**Sorting exported spans by kind**

Tomasz loads Claude Code trace data into a warehouse table that keeps each record's attributes. He wants to count API requests separately from tool calls, and he has been guessing the kind of record from which columns happen to be filled in.

Claude Code's tracing, a beta OpenTelemetry feature, already labels each record. Every span carries Claude Code's standard telemetry attributes plus a `span.type` attribute that matches the span's name. Span names include `claude_code.interaction` for a turn, `claude_code.llm_request` for an API request, and `claude_code.tool` for a tool call. Each kind of span then adds further attributes of its own. Tomasz can group rows by `span.type` and drop the guesswork.

Tracing is off until `CLAUDE_CODE_ENABLE_TELEMETRY=1` and `CLAUDE_CODE_ENHANCED_TELEMETRY_BETA=1` are both set and `OTEL_TRACES_EXPORTER` names an exporter, such as `otlp` or `console`.